Looking at an outgoing payment in his company's crypto ledger, a finance manager at a mining hardware reseller types, "what bill does this tx pay". He has not named any tool.

That wording is one of the trigger phrases for the `tres-invoice-bill-matching` skill in the TRES Finance plugin for Claude Code. The skill is meant to trigger whenever a user wants to match, link, close, reconcile or sync an invoice or bill against a blockchain transaction, even without those exact words. Other listed phrases include "match this invoice to a transaction", "set up this tx as AP" and "match AP/AR", where AP means accounts payable and AR accounts receivable. The limit is that it triggers only for explicit AP/AR matching or closing intent. His question names a bill that the payment settles, so it qualifies.